**Break a conversation on purpose, but only with test credentials**

Measurements of lost reasoning are trustworthy only after the Claude API has been seen reporting a known break. On a model with preserved thinking, such as Claude Fable 5.2, that means editing the first user message of a short conversation and replaying a `thinking` block that was produced before the edit. Production traffic is off limits for this exercise, and a test key is what it runs on. The three billed requests involved, one mint and two replays, are the preserved-thinking self-test.